**How to run a fair effort sweep on the Claude API**

An effort sweep replays a fixed set of sample requests at several effort levels to compare cost and pass rate. It applies to Claude models that expose an effort parameter. These steps keep the numbers comparable.

1. **List the valid levels.** The levels a model accepts depend on the `thinking` setting your code sends. Some `thinking` settings reject the top levels with a 400 error, so sweep only the levels that are valid for your model and `thinking` setting together.
2. **Check for side effects.** If replaying a request would execute tools that mutate real state, point the replay at a scratch environment or stub those tools first. Where neither is possible, replay only the safe requests and say so in the report.
3. **Fix everything except effort.** The requests for each setting must be byte-identical apart from `output_config.effort`, and the model must be the same throughout.
4. **Give each level its own session.** Changing top-level effort in the middle of a session invalidates the prompt cache, which distorts the cost comparison.
5. **Finish one level before starting the next.** Complete every sample request at one setting, in a stable order, then move on. This keeps cache reads comparable across settings.

After the run, compare the cache meters, meaning the reported cache usage, for each setting. If they still differ materially, state that in the report and give more weight to output-side cost when judging which level is cheaper.